An agency that builds hotel concierge bots has one client on AWS, another on Google Cloud and a third on Microsoft's cloud. It wants a shared design in which the bot condenses a guest's chat when the app says so, and it needs to know whether every client can have it.

On-demand compaction, where a request with the `compaction` parameter returns a summary in place of a reply, is offered on these platforms:

- Claude API
- Claude Platform on AWS
- Amazon Bedrock
- Claude Models on Google Cloud, both Anthropic managed and Google managed
- Microsoft Foundry

Its status is beta on each of them, under the name `compact-2026-09-04`. One variation matters on AWS: with Amazon Bedrock's `bedrock-runtime`, the feature is available through the InvokeModel API, and the beta goes in the request body.